**`user_profile_ids`, `storage_capacity_reached` and `plugin_id` in the Java SDK**

`user_profile_ids` is a filter for listing workspaces that the Anthropic Java SDK added in version 3.18.0 on 2026-12-07. Two other names arrived in that release. `storage_capacity_reached` was a new error code on workspaces, and `plugin_id` was a new field in organization skills analytics.